A developer with an individual Claude Console account who tries to create an Admin API key is blocked until an organization exists, and the place to set one up is `platform.claude.com/settings/organization`. A claude.ai Team plan organization is excluded, although a company that has a Claude Console organization can work through that one. Claude Console and Claude Enterprise are the organization types that can use the Admin API.